**`event_id` and `content_index` on Managed Agents media errors**

`event_id` (string or null) and `content_index` (number or null) appear on these `session.error` types in the Claude API's beta Managed Agents sessions: `media_download_failed_error`, `media_processing_failed_error`, `image_dimensions_too_large_error` and `file_not_found_error`. On `media_download_failed_error`, `event_id` is the `id` of the event whose `content` holds the block, and `content_index` is the block's zero-based position in that `content`. Each field is null when its value is not known.